Devon builds mobile games and found a settings snippet for an asset-library tool, written for another AI client. The entry inside its `mcpServers` block is labeled `"Asset Library (beta)"`, and he isn't sure what to call the server in Claude Code.

When a server comes from another MCP (Model Context Protocol) client's `mcpServers` block, the entry's key normally becomes the server name. A key such as `example` is used as it stands. The exception is a key containing characters other than letters, numbers, hyphens, and underscores. Devon's key has spaces and parentheses, so he picks his own name using only the allowed characters, and passes the entry's object to `claude mcp add-json`:

```bash
claude mcp add-json asset-library '{"command":"npx","args":["-y","<MCP_SERVER_PACKAGE>"]}'
```

He then uses `asset-library` in later commands, for example `claude mcp get asset-library`.